Less time spent communicating status updates, and more time spent building, is the benefit that Anthropic claims for teams that share a live page of a coding session's progress. The company says such pages make collaboration on shared work easier. It made this claim on June 18, 2026, for artifacts in Claude Code, the web pages that update themselves as a session works.